**`tool_choice` of `auto`: the alternative to forcing a tool call**

`auto` is the `tool_choice` value to use in the Claude API when a forced tool call has left responses with no thinking block. Forcing means setting `tool_choice` to `any` or to a named tool, and in both cases the response begins with the call itself. After switching to `auto`, the request still needs to steer Claude toward the tool, so the prompt should state when the tool is to be called.